Gradial is an AI-native platform built by a software startup in North America. It executes the operational work that sits between a marketing brief and a live campaign, and its customers are enterprise teams. The platform's AI agents carry out workflow execution, which includes content authoring, asset tagging, governance, quality assurance (QA) and AI search optimization. Anthropic profiles the company in a customer case study titled "Gradial scales enterprise marketing execution with Claude Opus 4.7."